**A support bot that always begins with the same lookup**

*Q:* Our Claude API support agent opens each ticket by calling the customer-record tool. That round trip seems wasted. Can I just hand it the record?

*A:* Yes, and the technique is called prefetching. When a task's first tool calls are predictable, your application runs them before the first model call and places the results in the first user turn. Two side effects come with it. The calls that remain carry more input tokens, and the first call may now think before it produces any output. Time the typical wait and the slow tail, and if a person is watching for the first words to appear, measure time to first visible output as well.